`custom` is the `type` value for an Agent Skill that a developer uploaded through the Skills API. Its entry in `container.skills` on the Claude Messages API carries a generated `skill_id` of the form `skill_01AbCdEfGhIjKlMnOpQrStUv`. The `version` field is optional and accepts `latest` or a version ID shaped like `skver_01AbCdEfGhIjKlMnOpQrStUv`. The Python arguments below pin a version and include the required code execution tool:

```python
container={
    "skills": [{
        "type": "custom",
        "skill_id": "skill_01AbCdEfGhIjKlMnOpQrStUv",
        "version": "skver_01AbCdEfGhIjKlMnOpQrStUv",
    }]
},
tools=[{"type": "code_execution_20250825", "name": "code_execution"}],
```